**Why an older device may not connect to Claude in Chrome**

If a device running Claude Desktop on third-party (3P) doesn't connect to the Claude in Chrome browser extension, check its version number. A release earlier than 20.24353.0 makes the connection only when a particular connector setting is on. That setting is on the **Connectors** page under **Desktop 3P** and is named **Allow local MCP servers**. It has to remain on for as long as any device is still on such a release.